The `cold-start-interview` skill in Anthropic's litigation-legal plugin (claude-for-legal repository) interviews a lawyer, offers defaults along the way, and writes a practice profile covering risk calibration, landscape and house style. Among the things the skill states it does not do is "Decide the framework for the user." It describes its defaults as starting points and says that the user's judgment is the actual content of the profile.